**Verify issuer** and the connection test are the two checks built into the Claude Console's Connect workload wizard for Workload Identity Federation. The first is an optional dry run, done before anything is created, confirming that Anthropic can fetch and parse the JWKS (the provider's public keys) from the URLs you entered. The second runs after the resources are created and listens 15 minutes for a successful token exchange from your workload. If time runs out, the resources persist, and the federation rule's detail page lets you rerun the test.